Settings > Account is where a member of a Claude Team or Enterprise organization can start migrating a personal Claude account to the organization, at any time after joining. Begin from the organization account, not the personal one. Anyone currently signed in to the personal account should switch first by clicking their initials or name in the lower left corner. Team plans have one more entry point: the user is prompted about the migration when accepting the invite.